**Can a question and a photo share one message to Claude?**

Yes. A developer who has a photo of a landscape and wants its contents listed can put the photo and the request for a list into the same user turn. Claude reads the two together, because Messages API requests accept pictures alongside written text. The turn holds separate content blocks, one of type `image` and one of type `text`. On Claude Platform, this capability of the Messages API is called vision.